**Our company has three Anthropic organizations, and only one will use Enterprise Frontier Safeguards on Claude Platform on AWS. Will the other two notice anything when I agree to the terms?**

They might. Accepting the terms for Enterprise Frontier Safeguards (EFS, in beta) turns on the Compliance API, which starts recording activity. That happens for the organization you accept for, and also for any other eligible organization linked to your Verification Portal profile at portal.anthropic.com. So check whether the other two are linked to that profile before you click.

Timing doesn't shield an organization either. One that gets linked to the profile after you accept can get the Compliance API too.